A benchmark hourly rate mentioned only to dismiss it is still a number on the page, and it becomes the one people use. That is why a missing labor or burden rate must never be answered with a figure of any kind in Claude for Manufacturing, whether invented, borrowed from industry norms, given as an example or range, or raised in order to reject it. The prohibition applies to the plugin's skills and is laid down in its shared file `secret-config.md`.